**Q: Session budget vs. `max_tokens` vs. workspace spend limit: do I need all three, or is one redundant?**

None replaces another, since each works at a different scope on Claude Platform:

- **`max_tokens`** limits the length of a single response.
- **A session budget** limits what one Claude Managed Agents session can spend. Its amount is given in cents, so "500" means $5.
- **A workspace spend limit** is the final backstop behind both.

Set each control where it applies. A Managed Agents session that you want stopped at a dollar figure needs a session budget, because `max_tokens` only concerns one response at a time. Don't treat `max_tokens` as a savings tool: the model can't see it, and turns that get cut off are still billed.